A finance analyst is estimating the staff time for moving a large body of old code and wants a reported example of what AI assistance changed elsewhere. DoorDash co-founder and CTO Andy Fang gave one in an Office Hours interview with Boris Cherny, creator of Claude Code at Anthropic. Describing results after DoorDash's adoption of Claude, Fang said an engineer carried out a massive code migration that would historically have taken four engineers over a quarter. "One person did it in three weeks," he said. The analyst should treat this as Fang's account of a single project at DoorDash, with the four-engineer figure as his estimate of the historical effort. Fang mentioned it while discussing his challenge to finish projects in 3 to 5x less time.